Hannah's brand team writes the company's marketing guidelines and revises them often. Agencies ask why a creative was rejected, the same ad gets checked again for each new placement, and nobody on her team writes code.

Her situation matches the good-fit conditions of the Claude Cookbook guide "Content policy enforcement with Claude". The pattern suits cases where the policy is your own and changes often, verdicts must be explained to submitters or auditors, the same content is re-checked across placements or policy versions, and the policy owners aren't engineers. Claude compiles the plain-English policy into deterministic JSON rules and can add a rule from one sentence. Claude extracts fields from each creative, and a model-free engine gives a verdict with a trace. Re-evaluating existing extractions is free, although a rule with a new derived field requires re-extraction.